Is the bug in the application code or in the cloud setup? A developer whose library catalog tagger runs in an ECS task cannot tell, because every sign-in to the Claude API passes through several layers of their own code.

Workload Identity Federation, which exchanges an AWS-signed identity token for Claude API access, can be verified with no application code. From inside the workload, the AWS CLI requests a JSON Web Token (JWT) from STS:

```bash
JWT=$(aws sts get-web-identity-token \
  --region us-east-1 \
  --audience "https://api.anthropic.com" \
  --signing-algorithm RS256 \
  --duration-seconds 300 \
  --query WebIdentityToken --output text)
```

The `--region` flag is there because this operation is available only on regional STS endpoints. The developer then exchanges the JWT directly, sending it as `assertion` in a JSON POST to `https://api.anthropic.com/v1/oauth/token`, and inspects the response. Success returns an `access_token` that starts with `sk-ant-oat01-` and an `expires_in` value in seconds.